**Decision guide: approval prompts for connector tools in Claude Desktop v20.12914.0**

Claude Desktop v20.12914.0 (2026-12-31) changed when Claude asks before using connector tools in third-party (3P) deployments. In three of the cases below, the remedy is `toolPolicy`, the administrator setting in which a tool can be set to `ask`.

*Your organization uses the built-in Microsoft 365 connector in Code sessions.* Most tools that write, such as those that share or delete files, stopped asking in Bypass permissions mode. They also stopped asking in Auto mode when Claude's safety check passed. Sending mail, Teams posts, and calendar changes still asked. If you want prompts for the other write tools, set them to `ask` in `toolPolicy`.

*Your organization hosts its own Microsoft 365 server.* Look at the name of its `managedMcpServers` entry. With the name Microsoft 365 or `m365`, including variants with `-`, `_`, or other capitals, Claude began reading mail, calendars, Teams chats, and files in chats and tasks without asking. Setting those tools to `ask` in `toolPolicy` brings the question back.

*Your users draft Slack messages.* In chats and tasks on the user's computer, outside Auto mode, Claude began saving a draft in the user's own Slack with no prompt. Sending still asked. Set `slack_send_message_draft` to `ask` in `toolPolicy` if drafts should need approval too.

*A connector tool should prompt on each use, even in Auto mode.* The release added "Always ask" for the tools of an organization's connectors, where Auto mode is available. With that option, Claude asked before every use of the tool, and Auto mode was no exception.